**Worked example: two runs of cancel-ralph**

The Ralph Loop plugin for Claude Code, published in the anthropics/claude-plugins-official repository on GitHub, repeats one prompt within a session so that Claude keeps working on a task. Its cancel-ralph command ends a running loop. The two cases below trace the instructions that the command gives Claude.

*Case 1: a loop is running.* Suppose a developer started a loop earlier and it has reached its seventh iteration. The command's first instruction is to look for the loop file, `.claude/ralph-loop.local.md`, whose existence the command treats as the mark of an active loop:

```bash
test -f .claude/ralph-loop.local.md && echo "EXISTS" || echo "NOT_FOUND"
```

Here the output is `EXISTS`. Claude is told next to read the file and take the value of its `iteration:` field, where the current iteration number is stored. In this example the value is 7. Deleting the file is the step that cancels the loop:

```bash
rm .claude/ralph-loop.local.md
```

The report follows the template "Cancelled Ralph loop (was at iteration N)", with N replaced by the value just read. The developer would see "Cancelled Ralph loop (was at iteration 7)".

*Case 2: nothing is running.* Suppose the developer runs the command again right away. The file was removed in the first case, so the same test prints `NOT_FOUND`. For that result the command prescribes one sentence: "No active Ralph loop found." The read and remove steps belong only to the `EXISTS` branch.